An agency modernizes legacy applications and never knows whether the next client runs PHP, Java or Ruby. Its engineers keep a hand-edited registry allowlist for their migration agent, and it is always one language behind.

One flag in Claude Managed Agents (beta) covers this case. In a cloud environment with `limited` networking, setting `allow_package_managers` to `true` opens public hosts for ten ecosystems on top of `allowed_hosts`: code hosting, Node.js, Python, Rust, Go, Java, Ruby, PHP, Ubuntu (apt) and containers. In the Python SDK:

```python
environment = client.beta.environments.create(
    name="legacy-migration",
    config={
        "type": "cloud",
        "networking": {"type": "limited", "allow_package_managers": True},
    },
)
```

Anthropic maintains the host list and can change it. The flag also carries a risk when the agent handles untrusted input such as client repositories: a successful prompt injection, meaning planted instructions that steer the agent, could use an allowed host to copy files out of the sandbox.